**Help me read this tools entry**

*Our repo has the snippet below in a Claude API request. Does it mean that Claude Opus 5.6 handles the whole conversation?*

```json
{"type": "advisor_20260301", "name": "advisor", "model": "claude-opus-5-6"}
```

It doesn't. That entry defines the advisor tool (beta), and its `model` field picks only the advisor: the higher-intelligence model that gives strategic guidance mid-generation. Here that is Claude Opus 5.6. The model running the conversation is the executor, the faster and lower-cost model named in the request's top-level `model`, so look there to see which model generates most of the tokens.

One warning applies to this snippet. Claude Opus 5.6 requires data retention as an advisor, and an organization that doesn't meet the requirement gets `400 invalid_request_error`. Such an organization should use `claude-opus-5-5` in the tool definition.